**`errors.jsonl` as grounds for discarding a round**

`errors.jsonl` is the file to consult before trusting a new score in eval hill-climbing, the practice of changing a Claude-powered app and re-running a fixed eval round after round. It shows each round's infrastructure health in three forms: retries, timeouts and served-model mismatches. Set that profile beside the one from the baseline run. If the two differ grossly, the round is void. Its score is left out of comparisons with other rounds, and the round is run again.